**Q: Which data protection authorities and state regulators should I expect to have no RSS when I configure the regulatory-legal plugin?**

The reg-feed-watcher source catalog in Anthropic's claude-for-legal repository, with URLs verified as of May 2026, lists several. Ireland's DPC has no RSS, and the catalog calls it critical for GDPR enforcement. The California Privacy Protection Agency (CPPA) offers an email list only, with no RSS located. NYDFS and Germany's federal data protection authority, the BfDI, are HTML only. The state attorneys general of New York, Illinois, Colorado, Connecticut, Virginia and Massachusetts publish press-release HTML pages without RSS. Covering any of these takes web-page change detection (not currently built in), email forwarding, or the skill's "manual entry" path.